**Q: A worksheet made up entirely of guided practice would miss the student agency check in the k12-teacher-skills rubrics, right?**

Right, if the student-facing materials contain nothing else. The "student agency" check in Anthropic's k12-teacher-skills rubrics requires student-facing materials to include at least one open-ended or reflective prompt, not only guided or structured practice. Guided and structured practice can still be present, as long as an open-ended or reflective prompt appears as well. Student agency is one of three specific checks in the Rigor (R) bucket, the group of criteria that evaluate whether an output maintains grade-level cognitive demand.